# Decision guide: read scope, write scope or both in Zoom classic OAuth

Zoom's classic OAuth scopes, the named permissions for its APIs, often come as a read and a write counterpart. Whether the write scope's API list also contains the read APIs depends on the product. The cases below follow the scopes reference in the partner-built Zoom plugin (anthropics/knowledge-work-plugins), which is based on Zoom's developer docs.

**Working with data requests (Zoom Account)?** An app that only lists request history, lists the downloadable files of an export request, or gets the download link for a data access request file matches `data_request:read:admin`. An app that creates an export or deletion request, or cancels a deletion request, matches `data_request:write:admin`. Here the write list includes all three read APIs.

**Working with Zoom Docs files?** `docs:read` gets a file's basic info through Get metadata of a file and List all children of a file. `docs:write` edits basic info through Create a new file and Modify metadata of a file. The two lists share nothing.

**Working with Zoom Events access links?** Getting or listing links belongs to `zoom_events_access_links:read`. Creating a link, updating event access and deleting a link belong to `zoom_events_access_links:write`. Although the write scope's description begins "View and Manage", its list omits the get and list APIs.

**Working with attendee actions, which the host performs for an event or session?** `zoom_events_attendee_actions:read` lists event and session attendee actions, and `zoom_events_attendee_actions:write` updates them. These lists are also separate.

For Docs, access links and attendee actions, an app that both reads and changes data finds its APIs split across two scopes. The access link and attendee action scopes each have an `:admin` variant as well.